**Data-handling summary for the agents, sessions and environments endpoints**

*I'm writing up notes on Claude Platform features. What's the data-handling status of Claude Managed Agents, and does self-hosting change it?*

The status applies to `/v1/agents`, `/v1/sessions` and `/v1/environments`, the endpoints of the Managed Agents beta:

* **Zero data retention (ZDR):** Managed Agents is not eligible. The single exception is self-hosted Managed Agents under Legacy ZDR.
* **HIPAA:** Managed Agents is not eligible, and that holds for all of its sub-features.

Self-hosting therefore matters for ZDR under Legacy ZDR, while the HIPAA status carries no such exception. Your notes should also record that sessions are stateful resources, and their transcripts persist until you delete them.